**Three uses for Claude Code in Slack**

Claude Code in Slack, announced by Anthropic on December 8, 2025, came with three suggested uses. The first is bug investigation and fixes, where Claude is asked to investigate and fix bugs as soon as they are reported. The second is quick code reviews and modifications, such as implementing small features or refactoring code based on team feedback. The third is collaborative debugging, in which Claude informs its debugging approach with context from team discussion, such as error reproductions or user reports.